Two needs in a Claude Agent SDK application point to the same feature. One is a chat interface in which people keep sending follow-up messages while a long-running operation is underway. The other is handing Claude information it needs before it has asked a question about it. For both, the developer uses streaming input.